A plant manager notices that her inspectors catch defective castings quickly, yet weeks pass before anyone can say what caused them. She wonders why that middle stretch takes so long.

The root-cause-capa skill in Anthropic's Claude for Manufacturing plugin is written for that stretch. It describes its job as the step between "we found a bad part" and "we fixed the reason." According to the skill, this is slow, expert work, and it is slow because the evidence sits in four systems that nobody looks at together.

Its answer is to look at the evidence together. The skill has Claude align sensor, inspection, production and maintenance data onto one timeline around the event and verify the clocks. Claude then runs pattern checks in code and builds candidate causal chains ranked by the strength of their evidence.